**First week with Claude, and the word "betas" in the Python samples confuses me.** *What changes when a request includes something like `betas=["mcp-client-2025-11-20"]`?*

That argument sets a beta header on the request. On the Claude API, a beta header gives you access to experimental features and new model capabilities before they become part of the standard API.

`mcp-client-2025-11-20` is a beta of the MCP connector, which lets a Messages API request use remote Model Context Protocol (MCP) servers. It is one of the headers accepted for MCP tunnels on Claude Platform, a research preview for reaching private MCP servers; `mcp-client-2026-09-15` and `mcp-client-2026-11-21` are the other two. In the Python SDK you pass the value in `betas` to `client.beta.messages.create`, and the HTTP header it corresponds to is `anthropic-beta`.